**Listing, adding, updating and deleting legal hold matters in Zoom Team Chat**

Managing legal hold matters through the Zoom Team Chat API takes four calls spread over two paths. Listing and adding need no matter ID, while updating and deleting put `{matterId}` in the path.

```
GET    /chat/legalhold/matters
POST   /chat/legalhold/matters
PATCH  /chat/legalhold/matters/{matterId}
DELETE /chat/legalhold/matters/{matterId}
```

In the Zoom plugin's Team Chat reference, the GET that lists matters is `listLegalHoldMatters`, the POST that adds one is `addLegalHoldMatter`, the PATCH that updates one is `updateLegalHoldMatter`, and the DELETE is `deleteLegalHoldMatters`.